To keep the history tidy, the developer of a car-sharing fleet assistant plans a helper that shortens Claude's reasoning and reassembles each reply before sending lookup results back. A reviewer flags it before the merge.

The reviewer is right. In a tool loop with thinking on the Claude API, thinking blocks (the parts of a response that hold Claude's reasoning) must go back unchanged. If the loop edits or rebuilds them, the API returns a 400 error. The fix removes code: append the whole response to `messages` first, then add the tool results. In the Python SDK, for a claude-opus-5-6 request with adaptive thinking:

```python
# Send the response back whole, thinking blocks included
messages.append({"role": "assistant", "content": response.content})
messages.append({"role": "user", "content": results})
```

Here `results` is the list of `tool_result` blocks. Any shortening for the screen can work on a separate copy, leaving `response.content` untouched.